**`speed` and `usage.speed` in the Anthropic Ruby SDK**

The `speed` parameter and `usage.speed` were added to Messages in version 1.80.0 of the Anthropic Ruby SDK, released on 2026-10-15. That version made two other API changes. It added `between_tools` to the thinking types listed in model capabilities, and it began returning a Console organization's usage-tier spend cap as a spend limit that is read-only.